HTTP 401 is the Claude API's answer when a request from the Anthropic C# SDK carries no credential at all. An `AnthropicClient` whose `ApiKey` and `AuthToken` are both unset does not automatically hit this error, though. The client is able to locate a credential from a CLI sign-in or from Workload Identity Federation, and in that case neither property has to be set.